**String versions and Number versions in the Anthropic Terraform provider's agent list**

A `version` field does not always have the same type in the `anthropic_beta_agents` data source of the public beta Anthropic Terraform provider. Saved agents that a workflow run's plan can use, known as predefined agents, carry a Number. Skills carry a String, next to a String `skill_id` that is also read-only. That pair of skill fields is found in both `items.skills.anthropic` and `items.skills.custom`.

```text
items.multiagent.multiagent_20261001.workflows.enabled.predefined_agents.version  (Number)
items.skills.anthropic.version  (String)
items.skills.custom.version     (String)
```